Over-triggering, meaning a skill firing more often than strictly needed, is the direction the skill authoring reference in Anthropic's Small Business plugin tells authors to lean when writing a skill's description. Its reasoning compares two costs. A skill that fires when it wasn't needed costs one sentence. A skill that stays silent when it was needed costs the owner their afternoon, and the owner then concludes that the whole thing doesn't work.